**The RDS certificate bundle after an AWS CA rotation**

The AWS RDS certificate bundle is a file that the Claude apps gateway example in `examples/gateway/aws` copies into the runtime image through its `Dockerfile`. The provisioning script `setup.sh` downloads the file only when it's missing, so an existing copy in the build context is reused. After an AWS certificate authority (CA) rotation, delete the RDS certificate bundle from the build context and rebuild the image under a new tag.